**Telling Claude which fields a tool takes**

To let Claude call a developer-defined tool through the Claude API, the request has to say what the tool is called, what it is for, and which values it accepts. Each value gets a type and an explanation, and a separate list names the required ones. In Python, the Claude Cookbook's vision-with-tools recipe writes the accepted values as an object schema, abbreviated here to two fields:

```python
"input_schema": {
    "type": "object",
    "properties": {
        "calories": {"type": "integer", "description": "The number of calories per serving"},
        "protein": {"type": "integer", "description": "The amount of protein in grams per serving"},
    },
    "required": ["calories", "protein"],
}
```

That `input_schema` key sits beside `name` and `description` in the tool dictionary.